A used-car valuation assistant streams Claude's replies through a small relay server, which forwards text, tool input and thinking to the service that stores the conversation. The relay has an allowlist of three delta types and silently drops anything else.

A fourth type has to pass. In a Claude Messages API stream, the last delta of every `thinking` block is a `signature_delta`. This holds with both thinking `display` values, `"summarized"` and `"omitted"`, so even a block whose `thinking` strings were all empty ends with one. The client must keep that delta's `signature` with the block it belongs to.

It matters for this product because during tool use, `thinking` and `tool_use` blocks must go back to the API as they came. The relay should forward `signature_delta` events, and the storage service should save the `signature` alongside its `thinking` block.